**The 4,096 product rule for mod backdrops**

A backdrop whose tags nest 64 levels deep (root `<svg>` included) and that has 65 countable links gives a product of 4,160, so the Desktop app won't draw it, since the ceiling is 4,096. Links here means `<marker>`, `<clipPath>`, `<mask>`, `<pattern>`, and `<use>` elements added together, and the figure never exceeds how many `id` attributes exist. This depth-times-link-count rule applies in the Desktop app to the `source` of a Claude Code mod's backdrop `Svg`.